Once the repair was finished, a university library's administrator brought a paused research-assistant agent back into service. Two things puzzled her: a session that had been stopped midway sat idle, and later the agent was paused again although nobody had clicked anything.

Both match how resuming works in Claude Managed Agents. After she clicks **Resume** and confirms with **Resume agent**, new sessions can start again, and a stopped session continues at its next message. The idle session was waiting for one. The sandboxes that the pause ended don't come back.

The second pause is explained by risk detection's automatic pause, which the library had turned on. With automatic pause on, the next check can pause the agent again.